**Which effort level should I begin with in Claude Code?**

*I'm new to Claude Code. Defaults in most tools seem like arbitrary guesses, so what effort value should I pick instead?*

Begin with the default. The effort level controls how many resources the model spends on a task, and the default sits in the middle of the range. It was not picked arbitrarily: it is tuned for each model to the level at which most tasks finish without overspending. That tuning is the reason it works as a starting point, and you can adjust up or down from there as a task requires. If you have already changed the level, this command returns you to the model's default:

```
/effort auto
```